**Q: I heard an MCPB can give users a real folder picker at install time without me building any UI. True? And where would something like an API key go?**

A: True. The `user_config` block in an MCPB manifest defines install-time settings that the host shows in its UI, and `type: "directory"` renders a native folder picker. The build-mcpb skill in Anthropic's mcp-server-dev plugin gives this example, with `type`, `title`, `description`, `required` and a `default` that uses `${HOME}`:

```json
"user_config": {
  "rootDir": {
    "type": "directory",
    "title": "Root directory",
    "description": "Directory to expose. Defaults to ~/Documents.",
    "default": "${HOME}/Documents",
    "required": true
  }
}
```

For a value like a key, `sensitive: true` stores it in the OS keychain. The skill's `references/manifest-schema.md` lists all the fields.